Priya maintains a Postgres-backed reporting service and keeps her database password in `~/.pgpass`. She runs Claude Code with its sandbox on, and she doesn't want the test scripts and shell commands that run inside it to open that file. Until now she has renamed the file before every session.

Claude Code has a setting for this job: `sandbox.filesystem.denyRead`. It lists paths that sandboxed commands can't read, such as credential files that the default read policy would otherwise leave exposed.

```json
{
  "sandbox": {
    "filesystem": {
      "denyRead": ["~/.pgpass"]
    }
  }
}
```

The block suits Priya because her sandboxed commands never need the password. A developer whose commands still rely on a credential has a different need. To protect a credential file and keep it usable through the sandbox proxy, Claude Code provides `sandbox.credentials`, which is the setting to use instead.